**Header value `kind=predecessor_missing; pattern=not_applicable`**

`kind=predecessor_missing; pattern=not_applicable` in the Claude API's diagnosis header comes from the chain check of preserved thinking, in which each `thinking` block's signature records the previous thinking block. It means a thinking block was removed from the middle while the rest of the prefix stayed intact. The sibling kind `predecessor_reordered` covers blocks in a changed order. Replayed thinking blocks must form a contiguous window of the original: drop from the front or the back, never the middle. A forced strip should be deterministic and recorded, so it replays identically.